**What are the choices under Claude's Mobile app restriction setting, and what does each one block?**

The setting, available on Team and Enterprise plans, has three options that apply to work accounts:

- **No restriction:** Claude for iOS, Claude for Android, Claude for Intune and Claude in mobile browsers all work.
- **Block unmanaged apps:** Claude for iOS, Claude for Android and Claude in mobile browsers are blocked. Claude for Intune, an iOS app for Enterprise plans that has to be set up first, still works.
- **Block all mobile apps:** All four are blocked.

Claude Duet's mobile apps are treated like Claude for iOS and Android, so either block option blocks them as well. Some mobile browsers can't be detected and stay unblocked.